**What containers make up the Claude Enterprise MCP tunnel Compose file, and how locked down are they?**

The reference `docker-compose.yaml` has three services: `setup`, `mcp-proxy` and `tunnel-client`. All three pull in one shared YAML anchor with `<<: *hardening`:

```yaml
x-hardening: &hardening
  user: "65532:65532"
  read_only: true
  security_opt:
    - no-new-privileges:true
  cap_drop:
    - ALL
  logging:
    options:
      max-size: "10m"
      max-file: "3"
```

Each container therefore runs as user and group `65532` on a read-only filesystem, with `no-new-privileges` turned on and every capability dropped. Logging is limited by `max-size: "10m"` and `max-file: "3"`. Because the settings are defined once at the top of the file, an edit to the anchor reaches all three services.